**Resumable Messages on AWS and elsewhere**

Resumable Messages, which lets a Claude request pause, is in beta on these platforms:

- Claude API
- Amazon Bedrock, except in AWS GovCloud
- Amazon Bedrock (bedrock-runtime), through InvokeModel only (not Converse), and not in AWS GovCloud
- Claude Platform on AWS
- Claude Models on Google Cloud (Anthropic managed)
- Claude Models on Google Cloud (Google managed)
- Microsoft Foundry

Only the two Bedrock options carry availability notes.